`ANTHROPIC_SERVICE_ACCOUNT_ID` is an environment variable that the Anthropic SDK reads for Workload Identity Federation (WIF) on Claude Platform. It holds the `svac_...` tagged ID of the federation rule's target service account, and it is optional. Its counterpart in the `POST /v1/oauth/token` body, `service_account_id`, is optional as well. Neither setting picks the account, because the rule decides whom the token acts as. When either one is supplied, the only valid value is the ID of the account that the rule targets.

```bash
export ANTHROPIC_SERVICE_ACCOUNT_ID="svac_..."
```